**Claude posted an error in our thread when it tried to use a Claude Tag federated connection. I was going to just tell Anthropic "auth doesn't work." How much of the message do they want?**

They want the error text that Claude reported. When you escalate a federated agent access problem in Claude Tag to your Anthropic account team, include that text along with the HTTP status and the connection's name where the error shows one. For example, when AWS refuses the sign-in for a role, Claude reports `injection failed` with HTTP 502, and both the wording and the status belong in your report.

The connection name is especially useful: combined with the time of the failing request, it is enough for Anthropic to find the entry in its logs. Never send a token itself along with the error text.